`agent.thread_message_received` is read from the viewpoint of the thread whose stream carries it: in a multiagent Claude Managed Agents (beta) session, a message from another thread arrived there. On the primary thread, that message is a report or question from another agent to the agent the session runs. Its counterpart, `agent.thread_message_sent`, means the carrying thread messaged another thread, which on the primary thread is a task or follow-up sent to another agent.